**Choosing an audio format for a Zoom RTMS stream**

Stereo audio from Zoom RTMS works only with OPUS, so `channel` 2 has to be paired with `codec` 4; mono is `channel` 1. The remaining codecs are 1 (L16), 2 (G.711) and 3 (G.722). For sampling at 8, 16, 32 or 48kHz, `sample_rate` takes 0, 1, 2 or 3. Chunk length in milliseconds goes in `send_rate` and must be a multiple of 20. RTP is `content_type` 1 and RAW_AUDIO is 2, while `data_opt` is 1 for mixed audio and 2 for multi-streams. The partner-built Zoom plugin's manual WebSocket example (anthropics/knowledge-work-plugins) requests mono 16kHz L16:

```javascript
audio: {
  content_type: 2, sample_rate: 1, channel: 1,
  codec: 1, data_opt: 1, send_rate: 20
}
```